**Q: I'm new to administering Claude Enterprise. Can our people skip logging in to each connector and just go through our identity provider?**

Yes, with an option that is currently in beta. On a custom role's Connectors tab there is a **How members connect** dropdown with three choices. "Individually" means each member signs in to each connector with their own account. "Managed authorization (beta)" is the one you're describing: members connect automatically through your organization's identity provider and don't sign in themselves. "Set per connector" lets you pick Individually or Managed authorization separately for each connector, which suits a role where one method shouldn't apply to everything. You'll find the tab by opening the role in Organization settings > Roles.